`elst_` is the prefix on the ID of each version of Anthropic's zero data retention (ZDR) eligibility list. A company on Claude Platform uses the list to check which of its own customers ("end customers") can be offered ZDR on certain models. Anthropic publishes it as a series of versions, and every version is a complete CSV file. The company's Agreement with Anthropic makes the list confidential. Checking eligibility is the only permitted use, and access is limited to the people in the organization who need it for that work.